**When is it worth changing Claude's Slack settings through the API?**

*Q: What are the real use cases for adjusting Claude Tag settings? Our infrastructure is already in Terraform, if that matters.*

A: Claude Tag settings determine whether Claude is on in Slack and how it behaves. Four situations call for adjusting them:

- Claude needs to be on or off in a single channel.
- A workspace's channels should all behave the same way.
- Each channel must be approved before Claude answers in it.
- Your Slack configuration lives in a repository.

Terraform does matter. Since you already use it, manage Claude Tag with Terraform instead of changing settings through direct calls to the Claude Tag API, which is in beta and available only to Claude Enterprise organizations.